Jonas, a data analyst, found a handy plugin in a marketplace that his company doesn't manage and installed it himself. Its automatic cleanup step fires when he chats with Claude, and he wonders whether it will also fire when he opens his scripts folder in **Code**.

That step is a hook, which runs at a set point in a session. In Claude Desktop on 3P (third-party), for a plugin installed by the user from another marketplace, the place of installation decides. Its hooks run in tasks and chats if it was installed outside **Code**, and in Code sessions if it was installed for Claude Code.

Newer versions widen this: in local Code sessions in Claude Desktop 20.12914.0 or later, most plugins installed outside **Code** also run their hooks. On an older version, or if his plugin isn't among them, Jonas needs it installed for Claude Code.